**Config files are written. How do I bring up the MCP tunnel containers and check them?**

For the Docker Compose quickstart of MCP tunnels on Claude Platform (research preview), start everything and then search the logs of the two tunnel containers, `mcp-proxy` and `cloudflared`. On macOS or Linux, run:

```bash
docker compose up -d
docker compose logs mcp-proxy | grep "route configured"
docker compose logs cloudflared | grep "Registered tunnel connection"
```

Windows PowerShell users keep the same commands and search strings, swapping `grep` for `Select-String`:

```powershell
docker compose up -d
docker compose logs mcp-proxy | Select-String "route configured"
docker compose logs cloudflared | Select-String "Registered tunnel connection"
```

If either search returns nothing, wait a few seconds for startup and run it again.